**Two event subscription paths in the Zoom Marketplace API, compared**

The Zoom plugin in Anthropic's knowledge-work-plugins repository lists five event subscription operations in its Marketplace API reference. They are divided between a path with no identifier and a path that ends in `{eventSubscriptionId}`.

| Path | Method | Effect | Operation ID |
|---|---|---|---|
| `/marketplace/app/event_subscription` | POST | Create an event subscription | `createEventSubscription` |
| `/marketplace/app/event_subscription` | GET | Get a user or account event subscription | `getUserEventSubscriptions` |
| `/marketplace/app/event_subscription` | DELETE | Unsubscribe an app event subscription | `unSubscribeEventSubscription` |
| `/marketplace/app/event_subscription/{eventSubscriptionId}` | PATCH | Subscribe an event subscription | `subscribeEventSubscription` |
| `/marketplace/app/event_subscription/{eventSubscriptionId}` | DELETE | Delete an event subscription | `deleteEventSubscription` |

DELETE appears on both paths with different meanings. Without the identifier it unsubscribes, and with the identifier it deletes. Creating and subscribing are also separate operations: creation is a POST on the shorter path, while subscribing is a PATCH on the longer one.

The spelling of the prefix matters. These paths use the singular `/marketplace/app/`, as does `GET /marketplace/app/custom_fields` (`getCustomFieldValues`), which gets a user's custom field values. An app's logs use the plural instead: webhook logs come from `GET /marketplace/apps/{appId}/webhook_logs` (`getWebhookLogs`), and API call logs come from `GET /marketplace/apps/{appId}/api_call_logs` (`Getapicalllogs`). Sending app notifications follows a third pattern, since `POST /app/notifications` (`Sendappnotifications`) has no `/marketplace` segment at all.